**Questions and answers: Claude Tag at the law firm Moritz**

*What is Moritz?*
It is an AI-native law firm profiled in "The Claude Tag guide for startups" (November 13, 2026). It promises same-day turnaround on contracts and cites at least three weeks as the industry standard. Intake, quoting, staffing and follow-up all happen in Slack, with a thread per matter and a channel per client.

*What does Claude Tag do there?*
Claude Tag, which is Claude working inside Slack, takes on the administrative work around a case, such as follow-up questions, reminders and status updates. Client documents and privileged conversations with Moritz's lawyers are outside its access.

*What changed?*
Everyone from the CEO to paralegals asks Claude first. An answer that took as long as 30 minutes to dig out of Slack arrives in under two minutes. The end-of-shift update is drafted from the day's threads and needs a five-minute edit instead of about an hour of assembly.

*How does the firm explain the value?*
Co-founder and CTO Stefan Mandaric said: "A firm working across 44 countries generates hundreds of one-off questions a month that no one will ever build a feature for. Claude Tag answers them from our own history in Slack. Every answer is a thread with links, so institutional memory compounds."

*What instruction does the guide suggest for channels of this kind?*
Moritz appears under the guide's "Company brain" use case. The general starter instruction for it tells Claude to answer from code, docs and past threads and to link them. Where they conflict, Claude should check the code, state the current answer and flag the stale doc. When unsure, it should say so and tag the owner. Decisions get recorded in a designated docs location, and anything bound for a client needs a human check first.